Four kinds of information about a client engagement each have their own place in the regulatory-legal plugin of Anthropic's claude-for-legal repository. Client, counterparty, matter type, key facts and overrides go in `matter.md`. Events, decisions, drafts and reviews are logged by date in `history.md`. Free-form working notes belong in `notes.md`. Whatever skills produce for the engagement can go in `outputs/`, a subfolder that is optional. Together these make up a single matter's folder under the layout set by the `matter-workspace` skill.